An internal Skill registry is a catalog that an organization maintains when it deploys Agent Skills at scale. It holds one entry per Skill with five fields. Purpose states which workflow the Skill supports. Owner names the team or individual responsible for maintenance. Version gives the currently deployed version. Dependencies lists the MCP servers, packages, or external services that the Skill requires. Evaluation status records the date and results of the last evaluation. The registry goes together with naming conventions, which should be consistent across the whole organization.